After discovering unauthorized use of Claude's Microsoft 365 connector, an organization can cut access broadly or narrowly. In Microsoft Entra Admin Center it can withdraw every permission, or only specific ones. On Team and Enterprise plans, an Owner can stop all team members at once by disabling the connector in Claude organization settings. A single user can disconnect under Customize > Connectors. In that order, these are the tenant-level, permission-level, admin-level and individual revocation methods.